# Questions and answers on testing in anthropic-sdk-typescript

The answers reflect `CLAUDE.md`, the contributor guide of the anthropics/anthropic-sdk-typescript repository.

**What proves a behavior change works?**
A test that fails without the change and passes with it. Behavior is exercised through the public API while HTTP is mocked. When the code shapes a request, the assertions cover the wire request, meaning its method, path, headers and body.

**Aren't the generated tests enough?**
No. The generated tests for API methods check shapes against the mock server and nothing more, so a behavior test for hand-written code belongs in a hand-written file.

**What is that mock server?**
It is a Node-dependent mock of the API. Where `./scripts/mock` exists, `./scripts/test` launches it on port 4010, except when one is already running or `TEST_API_BASE_URL` is set. Running `./scripts/mock` starts it alone, and `--daemon` puts it in the background. Its default spec is `scripts/mock-spec.json.gz`, which a spec path or URL replaces.

**How should fixtures look?**
They are built from what the server sends, with keys and IDs that are obviously fake. In a stream fixture, a key the server omits is left out, not set to `null`.

**What about near-identical cases and process state?**
Cases that differ only in input share one parameterized test. A test that alters an environment variable or other process state restores it.

**Does every test assert behavior?**
A tripwire test asserts none. It sets a hand-written list against the generated type the list came from and fails once the spec changes one but not the other, naming in its message or comment the hand-written code to update. Lists already checked by the compiler or type checker need no such test. The guide calls tripwires a stopgap, to be removed when the generator emits whatever depends on generated output.